**Keeping user-added local MCP servers blocked after migration**

An organization that used `isLocalDevMcpEnabled` set to `false` in its managed profile to stop Claude Desktop users from adding local MCP servers loses that block once a device runs on the Enterprise Admin Console's configuration. The profile's value no longer stops servers that users add themselves. To continue blocking them, an admin opens the console's **Connectors** page and turns off **Allow local MCP servers**.